**Words written once, counted under two models**

A few sentences streamed by one Claude model before it declines leave a mark on two token counts. The model that wrote them has them in its `output_tokens`. The model that takes over has them in its `input_tokens`. A cost estimate for the request should expect that overlap between the two attempts. This counting rule applies to streamed responses under server-side fallback, the beta Claude API feature that retries a refused request on a fallback model.